**Q: I have a plugin's ID from our Claude Enterprise org. How do I pull up just that one plugin through the API?**

Call the Get Plugin endpoint of the Claude Plugins API: `GET /v1/organizations/plugins/{plugin_id}`. It retrieves one Plugin by its ID and returns a `BetaPlugin` object.

```bash
curl https://api.anthropic.com/v1/organizations/plugins/$PLUGIN_ID \
    -H 'anthropic-version: 2026-10-21' \
    -H "Authorization: Bearer $ANTHROPIC_API_KEY"
```

Authenticate with an Admin API key that has `read:plugins` or `read:org_audit`, or with a Compliance Access Key that has `read:compliance_org_data` (accepted only while the Compliance API is enabled). The Plugins API serves Claude Enterprise organizations only. Claude Platform (Claude Console) organizations and organizations with HIPAA readiness enabled can't use it.